**Blocking the end of a turn on failing tests**

You may want Claude Code to be unable to finish its turn while the test suite is failing, especially on a run that no one is supervising. That requires a check that executes the tests and, on a failure, refuses to let the turn end. With it in place, passing tests become a condition for finishing instead of something Claude merely reports. The Claude Code hook that does this job is a stop hook.